**Claude Compliance API: endpoint for who's in an org?**

Use the organization users endpoint, which lists the current user members of an organization:

```
GET /v1/compliance/organizations/{org_uuid}/users
```

Replace `{org_uuid}` with the identifier of the organization whose members you want. The operation is named "List organization users" in the Claude Compliance API, and its description specifies current members, so it answers the question of who belongs to that organization now. It works on one organization per path. To see which organizations exist under the parent organization in the first place, call `GET /v1/compliance/organizations`, which lists them.